**Porting my Managed Agents curl call to Claude Platform on AWS. I figured I'd keep `Authorization: Bearer $ANTHROPIC_API_KEY` and only swap the host. Correct?**

Anthropic's curl example for the beta Send Events endpoint on Claude Platform on AWS doesn't use an Anthropic API key. It authenticates with AWS SigV4 request signing, using your AWS credentials:

```bash
--aws-sigv4 "aws:amz:$AWS_REGION:aws-external-anthropic" \
--user "$AWS_ACCESS_KEY_ID:$AWS_SECRET_ACCESS_KEY" \
-H "x-amz-security-token: $AWS_SESSION_TOKEN"
```

The `--aws-sigv4` value includes your region and ends in `aws-external-anthropic`. The `--user` option pairs the access key ID with the secret access key, separated by a colon, and the session token travels in the `x-amz-security-token` header. These lines take the place of the bearer header on requests to `https://aws-external-anthropic.$AWS_REGION.api.aws/v1/sessions/$SESSION_ID/events`.